`vault_ids` is the parameter of `client.beta.sessions.create` that attaches vaults to a Claude Managed Agents session. A vault holds the credentials for the MCP (Model Context Protocol) server URLs that the agent declared. Authentication belongs there and stays out of the agent's `mcp_servers` declaration. In this Python example, `agent`, `environment` and `vault` already exist.

```python
session = client.beta.sessions.create(
    agent=agent.id,
    environment_id=environment.id,
    async_tools={"type": "enabled"},
    vault_ids=[vault.id],
)
```